**In Claude Code, what comes back if an MCP tool gets called before it has been loaded?**

The error includes the tool's input schema, as of Claude Code 2.1.318. An input schema is the description of the input that the tool accepts. The changelog for 2.1.318 lists this as an improvement to MCP tool errors and words it this way: "a call made before the tool is loaded now returns its input schema". The improvement is described for that one situation, a call that arrives before the tool is loaded, and not for every kind of MCP tool failure.